**I returned to my terminal and saw `Background command "<description>" is still running` in Claude Code. What is that, and should I care?**

It means Claude is checking on a background command that stopped producing output while you were away from the terminal. It matters for usage, because every check-in reads your full context.

You can end the check-ins in two ways. Stop the command from `/tasks`, or, if you see the message and want the command to keep going, reply to Claude, which ends the check-ins and leaves the command running. Check-ins on a subagent's commands don't display this message, so its absence doesn't prove that none are happening.